# Change request: roll back the `sales-helper` plugin

**System:** an organization-owned plugin in a `manual` marketplace, managed with the Claude Platform Plugins API.

**Problem.** Members lost the plugin after the newest version was uploaded. That version's `content_scan` object, which reports the scan of its files, reads `completed` with `fail`. The requester looked at `status` before interpreting `reason`, because the field has two meanings. With `completed` and `fail`, `reason` names the main concern the scan found. With `errored`, the object has no `assessment` and `reason` only explains why the scan errored. In this case it is a real concern about the files.

**Proposed change, step 1.** Set `served_version_id` to the previous version, whose scan does not withhold the plugin. It becomes the served version and members get the plugin back.

**Risk for the approver to accept.** Choosing a served version pins the plugin permanently. The fix will not reach members by being uploaded; a person or a script has to select it.

**Proposed change, step 2.** Edit the files to address the concern in `reason` and store them as a new version.

**Proposed change, step 3.** Read the new version's scan and respond as follows:

| Scan of the fixed version | Response |
| --- | --- |
| `pass` or `warn` | Set `served_version_id` to the fixed version. |
| `completed` with `fail` | Change the files again and store another version. |
| `completed` with `unknown` | Store a new version as the first step. |

**Alternative considered.** A failed scan can be allowed in claude.ai, which accepts the concern and leaves the files as they are. The plugin's owners preferred to change the files.